# How to triage an OAuth failure in a Zoom SaaS app

These steps follow the `zoom-oauth` skill of the partner-built Zoom plugin, found in Anthropic's knowledge-work-plugins repository. They assume a SaaS app that serves other Zoom users. The skill assigns that kind of app to User OAuth, with tokens kept encrypted in MySQL and renewed by automatic refresh middleware in production.

1. **Read the error code.** The skill uses the number to select the first guide.
2. **For 4709, open `troubleshooting/redirect-uri-issues.md` before anything else.** The skill ranks this redirect URI mismatch as the most common OAuth error. The `redirect_uri` must match the app configuration exactly, trailing slash included.
3. **For token errors in the 4700-4741 range, begin with `troubleshooting/token-issues.md`.** It holds the diagnostic workflow. The skill's next stops are `concepts/token-lifecycle.md` and `examples/token-refresh.md`.
4. **For 4711, go to `troubleshooting/scope-issues.md`.** The message reads "Refresh token invalid", yet the skill's explanation is that token scopes don't match client scopes.
5. **Identify the scope style in use.** Classic scopes, the legacy kind, are written `resource:level`. Granular scopes, meant for new apps, are written `service:action:data_claim:access`, as in `meeting:read:list_meetings:admin`.

Knowing the layout under `oauth/` shortens the search when the first guide is not enough. Of its four folders, `troubleshooting/` contains the problem-solving guides, `concepts/` explains the core OAuth ideas behind them, and `examples/` shows complete working code to compare against. The last one, `references/`, has the full OAuth error code list along with the classic and granular scope references.